Mei has one NFS home directory and logs in to both a desktop and a remote compute box. She left a Claude Code session open on the compute box for days while updating on the desktop. The long-running session crashed, and its version is gone from disk, although she deleted nothing.

The Claude Code native installer removes old versions from `~/.local/share/claude/versions/` on its own. It keeps:

- the version the launcher points to
- any version a session on the same machine is running
- the two newest versions

It can delete the rest. When that directory is on shared storage, a session on another machine that is running a deleted version loses its binary, which explains Mei's crash.

With a custom launcher, Claude Code keeps every installed version and leaves cleanup to her. She should then delete a version only when no machine can still be running it.